The XMemo memory plugin for Claude includes seven hooks: `PostToolBatch`, `PreCompact`, `SessionEnd`, `SessionStart`, `Stop`, `StopFailure`, and `TaskCompleted`. Its Claude marketplace listing says when four of them run. `PreCompact` runs before a conversation is compacted, `SessionEnd` runs when a session ends, `SessionStart` runs when a session starts, and `Stop` runs when Claude finishes responding.